How many times should an unfinished turn be resent? A developer of a quiz generator for pub trivia nights never decided. The app's loop appends any paused Claude API response and sends the request again, with nothing bounding the repetition.

A paused response has `stop_reason: "pause_turn"`, which means the server-side sampling loop for tools such as web search reached its iteration limit. Appending and resending is the correct handling, so this loop needs no dedicated resume block. It still needs a cap on resumes to prevent an infinite loop. One pattern allows 5 resumes and then fails loudly, shown here in Python:

```python
if response.stop_reason == "pause_turn":
    if resumes >= 5:
        raise RuntimeError("giving up: turn still paused after 5 resumes")
    resumes += 1
```

The existing append-and-resend code follows this check.